`stop_details.fallback_credit_token` is not guaranteed to hold a value. Under the Claude Messages API's fallback credit beta (`fallback-credit-2026-07-01`), which discounts a retry on another model, some refusals arrive with no token at all. Code should allow for that, as this Python SDK argument does:

```python
fallback_credit_token=token or anthropic.omit
```

A retry can still be sent in that case, but any server tools that the refused request used can run a second time and be billed a second time.